**Quick one: is `strict: true` on a Claude tool just a post-hoc validator, or is it related to structured outputs?**

It is related, and directly so. Strict tool use is the Claude API feature you switch on by adding `strict: true` to a tool definition, so that Claude's tool inputs follow your JSON Schema. For each strict tool, the API takes the `input_schema` and compiles it into a grammar. That compilation runs through the same grammar pipeline that structured outputs, the feature for validated JSON responses, relies on. Because the two features share this pipeline, the data handling terms for structured outputs also cover strict tools. The type-safety guarantee on parameters applies when the response's stop reason is `tool_use`.